**How a sign-in token can leak into a conversation**

A token meant only for an MCP App's view can end up in the conversation if a client lets the model call the tool that issues it. From there, whoever gets the token can trade it for a session on the embedded website for as long as it hasn't expired. The setting that asks clients to withhold a tool from the model is `_meta.ui.visibility` with the value `["app"]`. Set it on the token tool, but in no client should it be treated as protection for the token's secrecy.